**Q: I opened a rubric CSV in Anthropic's k12-teacher-skills repo and the `Bucket` column just says P, R, O or M. What do those letters mean?**

They are the four categories of the P/R/O/M framework, which organizes the evaluation rubrics in the anthropics/k12-teacher-skills repository. P stands for Pedagogy, R for Rigor, O for Output/Formatting and M for Model Scaffolding. Every criterion in the rubrics falls into one of these four buckets, and the `Bucket` field records which one. Criterion IDs such as `P1` and `R3` carry the same letters. Learning Commons and Anthropic jointly developed the rubrics to benchmark the quality of K-12 classroom materials generated by the repository's skills and similar artifacts.